When a Claude Code subagent has neither an `effort` field in its definition nor an `effort` parameter on its invocation, its level comes from a fallback chain, provided it isn't a fork, a forked skill, or a teammate. A level in `CLAUDE_CODE_EFFORT_LEVEL` is used first. Failing that, the subagent takes the `effort` set for the subagent that spawned it, or a level that holds only for the current turn, like a skill's `effort`. The variable checked after those is `CLAUDE_CODE_SUBAGENT_EFFORT`.